Too much text and too little narration are opposite problems, and the right prompt change depends on the Claude model in use. If answers run long, the model may be Claude Opus 5, which needs a direct request for conciseness. Sparse status messages across a long tool-calling turn are typical of Claude Fable 5.1, where you delete update-suppressing rules before asking for updates. A first tool call with no introduction, plus occasional stretches of few updates, points to Claude Fable 5.2; request an opening line along with updates at regular intervals. Each model's own prompting guide covers these differences.